Pages decide for themselves to open extra tabs, and the click's result is where an application using the Claude API's browser use tool (`browser_toolset_20260801`) says so. The active flag goes on whichever tab the executor left active, here the new one. A failed click gets no announcement, and its tab simply joins the next successful result's inventory. A successful click returns text, all tabs and a `tab_opened` state change:

```json
{
  "type": "tool_result",
  "tool_use_id": "toolu_01EgTXj1FjE2FCTt2zNFWLao",
  "toolset_name": "browser",
  "content": [
    { "type": "text", "text": "Clicked element ref_5." },
    {
      "type": "browser_state",
      "tabs": [
        { "tab_id": "tab-1", "title": "Documentation", "url": "https://example.com/docs" },
        { "tab_id": "tab-2", "title": "Pricing", "url": "https://example.com/pricing", "active": true }
      ],
      "state_changes": [{ "type": "tab_opened", "tab_id": "tab-2" }]
    }
  ]
}
```